**Q: Say somebody types an address that was never registered into the forgot-password form. What does the sample authentication code in Anthropic's guide "Scaling agentic coding across your organization" do with that?**

It still reports success. The `request_password_reset` method of the sample `AuthSystem` class looks up the email and returns early when no user is found:

```python
user = self.db.get_user_by_email(email)
if not user:
    # Don't reveal if email exists or not
    return {'success': True, 'message': 'Reset instructions sent if email exists'}
```

The code comment states the reason, which is to avoid revealing whether the email exists. For a registered address, the method generates a reset token, calls `_send_reset_email`, and returns success with the message "Reset instructions sent".